**Q: Besides my own properties, what gets attached to each analytics row from Claude Code's telemetry mod?**

Each row carries what the CLI's own rows carry, gathered through `$` once a session: an event id, the install's device id, the signed-in account's ids, and the session's id, model, client type, entrypoint and interactivity. An `env` block adds platform, architecture, package managers and runtimes (from `$.session.machine()`), terminal, shell, CI, version control, the engine's version (from `$.session.version()`, empty on an engine that does not answer it) and more. The repository's remote hash sits beside the row's properties.

What only the engine knows is not on `$`: its runtime's version, the process's memory, the request's betas, the subscription tier and the calling agent. Those columns stay empty.